The security contact is one of the details that the Enterprise Frontier Safeguards (EFS) application requires; EFS is an Anthropic program in beta. This contact must be reachable 24/7, and your security team is the one to ask for it. When the application is made on Claude Platform, an additional rule applies: the contact has to be on your company's email domain.